**Extending trust step by step, per kind of task**

"Extend trust a step at a time, per kind of task" is an item in Claude Academy's checklist for human-agent teams. It sets a condition for giving an AI agent more room: the agent must first handle one kind of task well several times in a row. The team then widens what the agent may do on that task, so the added latitude is tied to the kind of work where the record was earned.